# Design note: displaying an agent's tool permissions on Amazon Bedrock

**Goal.** An internal dashboard shows what each Claude Managed Agents agent on Amazon Bedrock (beta) may do, using the `tools` array of the agent object that `POST /anthropic/v1/agents` returns. That array arrives with every default filled in.

**Common layout.** A toolset is a group of tools configured together. In Anthropic's example response, the `agent_toolset_20260401` and `mcp_toolset` entries each include a `configs` array and a resolved `default_config` with two members, `enabled` and `permission_policy`. The dashboard draws one card per toolset from those two parts.

**MCP cards.** An `mcp_toolset` identifies its server through `mcp_server_name`. The dashboard matches that string against the `name` of an `aws_agentcore_gateway` entry in `mcp_servers` and shows the entry's `gateway_arn`.

**Memory cards.** The `memory_toolset_20261030` toolset gives an agent access to the memory stores attached to its session. Its seven tools are shown in two columns:

- Reading: `memory_list`, `memory_read`, `memory_search`
- Writing: `memory_write`, `memory_str_replace`, `memory_append`, `memory_delete`

Every returned item in the memory `configs` array has four fields. `type` and `name` hold the same tool identifier, `enabled` is a boolean, and `permission_policy` is an always-allow, always-ask or auto policy. The array lists only what the request sent, in the same order, and is empty if nothing was sent. The dashboard therefore takes the settings of unlisted tools from the toolset's `default_config`.

**Caveat to display.** An enabled memory tool is offered only when the session has a `memory_store` resource, and a writing tool also needs a store attached `read_write`.